The Managed Agents MCP server quickstart (`mcp-server-typescript` in Anthropic's claude-quickstarts repository) exposes nine MCP tools. Eight of them wrap a single Claude Managed Agents endpoint each, one to one: `list_agents`, `get_agent`, `create_session`, `send_message`, `interrupt`, `get_session`, `list_events` and `archive_session`. The remaining tool, `wait_for_idle`, is a shim and does not map to one endpoint in this way.